The social studies worksheet template in Anthropic's `k12-lesson-differentiation` skill prints two sentence supports for students:

```markdown
**You can use these sentence supports:**
- "This source shows ___ because ___. This matters because ___."
- "My strategy was ______ because ______."
```

Above them sits a Vocabulary section filled by `from_shared: vocabulary`, which pulls the glossary from content shared across tiers. The renderer formats the term–meaning pairs itself, so the skill instructs Claude never to type a pipe-character table into a `text` field.